**My codemod for anthropic 1.x wiped out our `effort` setting**

I scripted the rewrite of schema dicts from `output_format` to `output_config` across our Python services. On calls that already had an `output_config`, the script swapped in a fresh one and `effort` vanished. What should the result look like?

**Answer:** Make the script merge. When a call in the `anthropic` Python SDK already passes `output_config`, the migrated schema dict is added as the `"format"` key of that same dict, next to whatever was there:

```python
# 0.x
client.beta.messages.create(
    ...,
    output_config={"effort": effort},
    output_format={"type": "json_schema", "schema": schema},
)

# 1.x
client.beta.messages.create(
    ...,
    output_config={"effort": effort, "format": {"type": "json_schema", "schema": schema}},
)
```

Create a new `output_config` only where none exists. The script should also skip calls whose `output_format` is a class name, since the helpers still accept types.